A QA team uses Claude in Slack for a routine task, and the same action keeps getting flagged or stopped partway through. Their lead, Marta, considers the action acceptable and is tired of the interruption.

The flag comes from Claude's permission checker, and Claude Tag offers auto mode allow rules for this case. An allow rule pre-approves an action that the checker would otherwise flag or stop. The rules apply to a scope's sessions, where a scope is a channel, a workspace, or the whole organization, so Marta can ask for the approval on the QA channel's scope.

Auto mode allow rules are among the settings at `claude.ai/admin-settings/claude-tag`. Most controls there need the Owner role or, on the Enterprise plan, the **Claude Tag Admin** permission, so Marta takes the request to someone who holds one.